# IT rollout checklist: Claude Desktop v2.42304.0 and v3.1623.0

**Windows security rules (v2.42304.0, 2026-10-15)**

- [ ] Search for rules that hold Claude's signing certificate itself, for example a Microsoft Defender certificate indicator.
- [ ] Add the renewed certificate to each one and keep the old certificate beside it. This release switched `claude.exe`, the bundled Claude Code helper, to the certificate that has signed the app and installer since v2.37337.1.

**Import from Claude (third-party) (v2.42304.0)**

- [ ] Expect copied scheduled tasks to retain their files and folders, an improvement made in this release.
- [ ] Where device management enabled the import and no HIPAA restriction applies, tell users that Settings > Import offers their instructions for Claude and Cowork, and that tasks keep tool approvals for local MCP servers that have not changed.

**Sign-in in third-party (3P) deployments (v3.1623.0, 2026-10-20)**

- [ ] Update onboarding notes for "Sign in with Claude Console". The release changed it to keep the user's sign-in, where it previously created an API key in the organization.
- [ ] Account for older keys still in use. A key that an earlier version created remains the one that the app uses until that user next signs in.

**Device-management profiles in 3P deployments (v3.1623.0)**

- [ ] Identify users who run the app on their own saved configuration.
- [ ] If the profile sets more than the app-behavior keys, warn those users first. When such a profile first applies while the app is running, the restart dialog shows immediately. Before this release, it came after `relaunchEnforcementHours`.